To add a room or area to an XactRestore estimate, Claude has the tool `CreateEstimateRoomOrArea`. Changing one is covered by `UpdateEstimateRoomOrArea`, copying one by `DuplicateEstimateRoomOrArea`, and archiving by `ArchiveEstimateRoomsOrAreas`. A fifth tool, `SearchEstimateGroupsRoomsAreas`, searches an estimate's groups, rooms and areas. This set of five belongs to Verisk XactRestore, the Claude marketplace plugin that connects Claude to Verisk's XactRestore.